**Architecture of the Zoom plugin's AI-powered Team Chat bot**

The architecture of the AI-powered Team Chat bot in the Zoom plugin (Anthropic's knowledge-work-plugins repository) runs in a line and then splits. A user sends a message, and the bot receives it as a webhook. The bot calls a large language model, Claude or GPT, and parses the model's response for intent, meaning the action the user wants. Three branches follow: create a meeting through the REST API, get user info through the REST API, or send a response in Team Chat.